`GET /api/v1/validate` is the Datadog REST API endpoint that validates the `DD-API-KEY` header, according to the datadog-api skill in Anthropic's claude-tag-plugins repository. No application key is required, and the response is:

```json
{"valid": true}
```

Two other endpoints are grouped with it. `GET /api/v1/org` returns the organization's settings and ID. `GET /api/v2/api_keys` lists API keys, but it requires an admin application key.